**Sizing a ticket to give Claude web access**

*Sprint planning tomorrow. How many days should I budget for the handler that runs Claude's searches, downloads the pages and feeds the text back through the Claude API?*

That handler isn't needed. Web search and web fetch are server-side tools, which means they run on Anthropic's infrastructure, unlike user-defined tools that your application executes itself. Your work is adding two definitions to the request's `tools` array:

```json
{
  "tools": [
    { "type": "web_search_20260318", "name": "web_search" },
    { "type": "web_fetch_20260318", "name": "web_fetch" }
  ]
}
```

With those declared, Claude takes care of the queries, the fetching and the result processing automatically.